The wealth management plugin is one of the five finance plugins that Anthropic built for Cowork, and it is aimed at advisors. Anthropic says it helps them analyze portfolios, identify drift and tax exposure, and generate rebalancing recommendations at scale. Like the other four, it is available in Anthropic's public finance plugin repository.